**First time doing this: how do we get Access Transparency turned on across our entire organization?**

Start with your Anthropic account representative and request it. Anthropic then reviews whether your organization meets the eligibility criteria. Once that is confirmed, Anthropic enables the capability at the organization level, which covers all of your workspaces.

From then on, Access Transparency records each human view of your retained covered content by an Anthropic employee as an `anthropic_access` activity. You receive these in your existing Compliance API Activity Feed, under your existing Compliance Access Key. If the Compliance API is currently off for your organization, turn it on and create a key so that you can receive the events.